On models later than Claude 5.5, a Claude API response that uses structured outputs or strict tool calls can occasionally end because its output failed to match your schema. The case is rare, but it calls for two steps ahead of a model switch: update the SDK, and add handling for a new stop reason. The value to handle is `schema_enforcement_failed`.